Michael Carpenter, Director of Product at Twilio, rejects the standard "build versus buy" framing for agent memory. His alternative is to build core pieces or an MVP, then integrate. For his Claude Code work he built local memory and dreaming systems himself, because the patterns are really just API calls and because deep integration into a workflow means understanding the abstraction first. He says the problem changed with scale: single-developer memory is a file-system problem, while multi-tenant agent memory with audit trails is an infrastructure problem.